Claude Design, Anthropic's design tool, is now built into Claude. Anthropic announced the change in the Claude changelog on December 14, 2026, in an entry titled "Claude Design is now built into Claude." According to that entry, a user can go from an idea to a design in the same Claude conversation. The work had previously taken place on a separate site at claude.ai/design, which Anthropic closed on the same date.